Jun practices alone and fears that a strict gate on downloads would block every community skill he tries, since no IT team curates approved publishers for him. In the Legal Builder Hub plugin's cold-start interview, the team-size answer (solo, small team of 2-5, or large legal department) feeds the mode default in `allowlist.yaml`, the file that the skill installer reads before fetching anything. Solo and small teams get permissive, while midsize, large, in-house and government users get restrictive.

Restrictive refuses unknown sources until the user adds them. Permissive flags unknown sources and asks before installing. The skill's reason for offering permissive to solo and small firms is that restrictive mode would refuse everything without IT-curated publisher lists. The choice is still Jun's: the skill tells Claude always to confirm the mode and never to write permissive without explicit user consent.